**The server refused a tool call under `auto` in Claude Managed Agents. I assumed I had the final say, so I sent an "allow" confirmation and got a 400. Why?**

Your client has no say over that call. Tool-use events such as `agent.tool_use` carry a field named `evaluated_permission`, the outcome of the permission check: `"allow"`, `"ask"` or `"deny"`. A `user.tool_confirmation` is valid only for an event whose value is `"ask"`, and one sent for any other event is rejected with a 400.

Calls that the server denied under the `auto` permission policy, where the server evaluates each call itself, fall in the rejected group: a client cannot override them. Check `evaluated_permission` first and confirm only the `"ask"` events.